Creating a feature flag, setting up an A/B test, analyzing the results of an experiment, and managing an experimentation workflow can each be handled directly from an AI coding assistant when the experiments live in GrowthBook. The component that makes this possible, according to its listing in the Claude marketplace, is the GrowthBook MCP Server, which lets AI assistants interact with that open source feature flagging and experimentation platform.